**Q: 21Vianet tenant, own Entra app already registered for Claude for Outlook. Is `graph_cloud` mandatory?**

You may leave it out. For 21Vianet and GCC High tenants, the Claude for Outlook add-in works out the cloud at sign-in from the authority host that Outlook reports.

Setting it explicitly is still recommended in one case: when your compliance program requires the endpoints to be fixed in the reviewed manifest and not derived at runtime. Use `graph_cloud=china` for 21Vianet, or `graph_cloud=us-gov-high` for GCC High.

The option to omit it doesn't extend to DoD tenants. They share an authority host with GCC High and always need `graph_cloud=us-gov-dod`.